**Questions and answers: memory versions on Google Cloud (Anthropic managed)**

*How do I retrieve a memory version through Google Cloud?*
A memory version is one entry in the history of a memory held in a Claude memory store. The beta Retrieve a Memory Version call goes to `claude.googleapis.com`, with your project, the `global` location, and your workspace ahead of `/invoke`:

```bash
curl https://claude.googleapis.com/v1/projects/$ANTHROPIC_GOOGLE_CLOUD_PROJECT/locations/global/workspaces/$ANTHROPIC_GOOGLE_CLOUD_WORKSPACE_ID/invoke/v1/memory_stores/$MEMORY_STORE_ID/memory_versions/$MEMORY_VERSION_ID \
    -H 'anthropic-version: 2026-10-21' \
    -H 'anthropic-beta: agent-memory-2026-07-22' \
    -H "Authorization: Bearer $(gcloud auth application-default print-access-token)"
```

*Where does the token come from?*
The command `gcloud auth application-default print-access-token` produces it, and the shell substitutes the result into the `Authorization` header.

*Which ID goes in which variable?*
The prefixes tell them apart. `MEMORY_STORE_ID` fills the `memory_store_id` path parameter and takes the `memstore_...` ID of the store that holds the version. `MEMORY_VERSION_ID` fills `memory_version_id` and takes the `memver_...` ID of the version to be read.

*Do I have to ask for the content?*
No. The `view` query parameter controls whether `content` is included, and it is `full` by default when retrieving. A redacted version still returns `null` for `content`.

*Why does my list of versions stop at 20 items per page?*
Check whether the list request sets `view` to `full`. Under that setting, list operations return 20 items per page at most. Their default view, shared with create and update operations, is `basic`.